**`linux-x64` in the binary download URL**

The `linux-x64` segment selects the platform of the `claude` binary that a Claude Code self-hosted runner image downloads:

```
https://downloads.claude.ai/claude-code-releases/${CLAUDE_CODE_VERSION}/linux-x64/claude
```

Replace it with `linux-arm64` for ARM nodes. On a musl-based image such as Alpine, use `linux-x64-musl` or `linux-arm64-musl`, and note that musl images need extra packages. Because this is the standard Claude Code release location, you can check the downloaded binary against the release's signed manifest. Self-hosted environments, which these runners serve, are in public beta on Team and Enterprise plans.